**Does the Activity Feed's 6-year retention also apply to chats and files?**

*New to the Claude Compliance API here. I saw "6 years" and figured that's how long everything sticks around.*

The 6 years covers only the Activity Feed, the Compliance API's record of organization events such as chat creation and file uploads. That retention is independent of your organization's content retention policy. Chat, file, and project content follows whatever retention rules are configured for your organization, and the default is indefinite. A user can also delete content sooner than those rules would remove it. So treat these as two separate clocks: the age of an event in the feed tells you nothing about whether the related content is still retained.